# Design note: who controls Claude Code telemetry under the Claude apps gateway

In a Claude apps gateway deployment, the administrator decides what Claude Code exports and where it goes.

**Activation.** The CLI exports nothing by default. The gateway enables telemetry on connected clients when two keys are both present in `gateway.yaml`: `telemetry.forward_to` and `listen.public_url`. It then pushes six variables via `/managed/settings`:

```
CLAUDE_CODE_ENABLE_TELEMETRY=1
OTEL_METRICS_EXPORTER=<otlp or none>
OTEL_LOGS_EXPORTER=<otlp or none>
OTEL_TRACES_EXPORTER=<otlp or none>
OTEL_EXPORTER_OTLP_ENDPOINT=<public_url>
OTEL_EXPORTER_OTLP_PROTOCOL=http/protobuf
```

Custom labels add `OTEL_RESOURCE_ATTRIBUTES` to the push.

**Signal selection.** Each exporter selector mirrors the destinations. One destination enabling a signal is enough for `otlp`, and a signal that no destination enables gets `none`. Before Claude Code v2.1.265 on the gateway server, all three were pushed as `otlp`, including signals without any opted-in destination.

**Destination lock.** A developer signed in through `/login` can't point exports elsewhere. Pushed variables land at the managed tier, so each overrides its locally set counterpart. Separately, while OTLP/HTTP export is enabled the CLI ignores any local endpoint, pushed variables or not. Only a policy that names your collector as the endpoint moves exports off the gateway.

**Tracing per group.** Traces additionally depend on `CLAUDE_CODE_ENHANCED_TELEMETRY_BETA`, which managed policies set in `env`. Give it `1` only in policies for groups meant to be traced. A policy silent on the variable takes the value from the `match: {}` catch-all policy, if that policy has one. A value of `0` blocks a group's traces even against a developer's local setting.